`openssl` handles server certificate renewal for Claude Platform MCP tunnels (research preview) deployed with Docker Compose without programmatic access. One command creates a signing request from `data/tls.key`, and a second signs it with your existing CA and overwrites `data/tls.crt`. The CA registered in the Claude Console stays the same. In a fresh shell, set `TUNNEL_DOMAIN` first.

```bash
export TUNNEL_DOMAIN=YOUR_TUNNEL_DOMAIN_HERE
openssl req -new -key data/tls.key -out /tmp/server.csr \
  -subj "/CN=${TUNNEL_DOMAIN}"
openssl x509 -req -in /tmp/server.csr \
  -CA data/ca.crt -CAkey data/ca.key -CAcreateserial \
  -out data/tls.crt -days 90 \
  -extfile data/tls.ext
```